# Exercise: rebuild every background compaction model list from six models

Background compaction (beta, Messages API) runs a conversation summary request alongside the live conversation. Each platform's list of supported models can be assembled from a shared core: Claude Opus 5.5, Opus 5, Opus 4.8, Sonnet 5.5, Sonnet 5 and Haiku 5.5. Try each sum before reading the result.

**Microsoft Foundry (hosted on Azure).** Add Claude Sonnet 5.6 to the core. The total is 7, and it includes no Mythos model.

**Amazon Bedrock.** Add Claude Fable 5.1, Fable 5, Opus 4.7, Mythos 5.1 and Mythos 5 to the core. The total is 11.

**Claude Platform on AWS.** Add Claude Fable 5.2, Fable 5.1, Fable 5, Opus 5.6, Opus 4.7, Opus 4.6, Sonnet 5.6 and Sonnet 4.6 to the core. The total is 14, again without any Mythos model.

**Amazon Bedrock (bedrock-runtime).** Take those 14 and add Claude Mythos 5.2 and Mythos 5.1. The total is 16.

**Claude Models on Google Cloud (Google managed).** Take the same 14 and add all three of Claude Mythos 5.2, Mythos 5.1 and Mythos 5. The total is 17.

**Microsoft Foundry (hosted on Anthropic).** No new sum is needed, because this list equals Google Cloud's 17. Foundry thus has two lists, and the Anthropic-hosted one is ten models longer than the Azure-hosted one.

**Claude API.** Add Claude Mythos Preview to the 17. The total is 18. This is the only step in which Mythos Preview appears, since no other platform lists it for background compaction.

Read from largest to smallest, the totals are 18, 17, 17, 16, 14, 11 and 7.